**Q: Can a plugin's MCP `headersHelper` script in Claude Code read the token from `userConfig`?**

No, Claude Code doesn't deliver `userConfig` values (the settings a plugin prompts its user for) to a `headersHelper`. The field's value runs through a shell, so a `${user_config.*}` reference in it is rejected and the component fails with an error.

The environment doesn't help either. A helper gets `CLAUDE_PLUGIN_ROOT`, `CLAUDE_CODE_MCP_SERVER_NAME`, and `CLAUDE_CODE_MCP_SERVER_URL`, but no option values, so there is no `CLAUDE_PLUGIN_OPTION_<KEY>` variable like the ones hook processes receive. Write the helper script so that it obtains the token on its own.